The Breakdown tab is a beta view in Claude for Government, announced on Dec 17, 2026, that Organization Owners can open. It shows usage and estimated spend along three dimensions: member, product, and model. An Organization Owner can also download the figures as a CSV file. For members of the organization, nothing changes with the arrival of this tab.